**Tens to hundreds of background agents**

Running tens to hundreds of background agents raises the question of where the plan and partial results are kept. In Claude Code they live in script variables, outside Claude's context window, and Anthropic says this arrangement "enables scale without losing instructional fidelity." The user does not need to spell out every detail of how the agents are arranged. The feature doing this orchestration is dynamic workflows. Anthropic's "Steering Claude Code" article of June 18, 2026 also gives five levels as the maximum nesting depth for subagents.